Overnight, a community radio station's studio is empty, yet its programming agent keeps proposing schedule swaps. By day the station manager decides. The developer needs one piece of code for both shifts.

Claude Managed Agents (beta, TypeScript SDK) leaves that decision to the client's event loop:

```ts
for await (const event of stream) {
  if (
    (event.type === 'agent.tool_use' || event.type === 'agent.mcp_tool_use' || event.type === 'agent.custom_tool_use') &&
    event.evaluated_permission === 'ask'
  ) {
    await client.beta.sessions.events.send(session.id, {
      events: [{
        type: 'user.tool_confirmation',
        tool_use_id: event.id,
        result: (await approve(event)) ? 'allow' : 'deny',
      }],
    })
  }
}
```

Here `stream` is the session's event stream from `client.beta.sessions.events.stream(session.id)`. The SDK does not supply `approve()`. The developer writes it, and it may ask a person or apply a rule. It should deny when unattended, so the station's version asks the manager during office hours and returns false at night.